Each of several common Pulumi tasks has a matching skill for Claude. Converting AWS CloudFormation goes to `cloudformation-to-pulumi`, and converting Azure ARM or Bicep templates goes to `pulumi-arm-to-pulumi`. Auditing packages across stacks belongs to `package-usage`, updating a provider to `provider-upgrade`, running Pulumi from code to `pulumi-automation-api`, and reviewing TypeScript/Python programs to `pulumi-best-practices`. All six come with the Pulumi plugin in the Claude plugin marketplace.